# Worked example: a team-only model on the Claude apps gateway, and undoing it

A payments team has a provisioned Amazon Bedrock model in its own AWS account, and no other upstream has that model. The gateway runs Claude Code v2.1.314 or later on every replica, so upstreams can take a `groups` list of identity provider groups.

```yaml
upstreams:
  - name: bedrock-payments
    provider: bedrock
    region: us-east-1
    auth: {}
    assume_role:
      role_arn: arn:aws:iam::111111111111:role/claude-gateway-bedrock
    groups: [payments-eng]
  - name: bedrock-shared
    provider: bedrock
    region: us-east-1
    auth: {}

models:
  - id: payments-model
    label: Payments model
    upstream_model:
      bedrock-payments: arn:aws:bedrock:us-east-1:111111111111:provisioned-model/abcdef
```

The ID `payments-model` is custom, meaning that it isn't a built-in Claude model, and its map names one upstream. A custom ID skips upstreams that are absent from its `upstream_model` map. The administrator avoids offering the same model's built-in ID, since developers on other teams could start on it by default and see their requests fail.

Later the gateway has to return to a version earlier than v2.1.314. Three possible edits have different outcomes:

- **Removing only `groups: [payments-eng]`.** The `bedrock-payments` upstream becomes available to every developer.
- **Removing the upstream but leaving its key under `upstream_model`.** Startup fails with `references unknown upstream`. A pricing override that still names it causes the same failure.
- **Removing the upstream, its `upstream_model` key and any pricing override that names it.** This is the correct preparation, and it is done before the rollback.

At least one upstream has to remain in the file, and here `bedrock-shared` meets that requirement.